**Reviewing a teammate's code: they GET and POST the very same Managed Agents URL, `/v1/sessions/$SESSION_ID/events`. Copy-paste bug?**

Your teammate has it right. On Claude Managed Agents (beta, header `anthropic-beta: managed-agents-2026-04-01`), that one path handles traffic in both directions, and the HTTP method decides which.

A POST pushes client events into the session. Its body is an object with an `events` array, which can hold types such as `user.message`, `user.custom_tool_result` or `user.tool_confirmation`:

```json
{"events": [{"type": "user.tool_confirmation", "tool_use_id": "sevt_abc123", "result": "deny"}]}
```

A GET on the identical path reads the session's events back, with further pages requested through a `page` query parameter. Reading over SSE uses a different URL, `/v1/sessions/$SESSION_ID/events/stream`, so expect to see that longer path only in streaming code.